**A config change that stopped replicas from booting**

Sofia, a DevOps contractor, added one key to a client's `gateway.yaml` so that developers could keep working through short database outages. After the rollout, some Claude apps gateway replicas came up and others refused to start.

The key was `store.readiness_grace_seconds`, which lets the `/readyz` readiness probe keep reporting ready for a set time after Postgres stops answering. It requires Claude Code v2.1.282 or later on the gateway server. An earlier gateway does not skip the key; it refuses to start when it finds it. The client's fleet was mixed, and the replicas that failed were the older ones.

The order of operations matters here. Sofia removes the key, upgrades every replica to v2.1.282 or later, confirms that none is left on an earlier version, and only then adds the setting again.